# Worked example: one customer through the Zapier for Home Services plugin

Consider a plumbing company that keeps its work in Housecall Pro and receives inquiries from Thumbtack. Four components of Zapier for Home Services, a plugin in the Claude marketplace, apply at successive points in its dealings with a single customer.

**The inquiry.** A homeowner contacts the company on Thumbtack. The `new-lead-intake` component captures the lead through Zapier, adds it to Housecall Pro and texts the homeowner back fast. It does the same for leads from Yelp, Angi, CallRail and Facebook Lead Ads, and it can add them to Jobber or ServiceTitan instead.

**The unapproved estimate.** The company sends an estimate and hears nothing. Quotes and estimates that customers haven't approved are the business of `estimate-follow-up`, which drafts a follow-up text or email. This component chases them through Zapier in Jobber, Housecall Pro, ServiceTitan, JobNimbus, DripJobs or Roofr.

**The visit.** Once a visit is on the schedule, `appointment-reminders` texts the homeowner beforehand, giving the arrival window and the technician. The details come through Zapier from the Housecall Pro schedule, and Jobber, ServiceTitan, ServiceM8 and Workiz schedules work too. The company can send reminders once or have them go out every evening.

**The finished job.** When the job is marked complete in Housecall Pro, `google-reviews` sends the homeowner a review link through Zapier, with the aim of getting more Google reviews. A job marked complete in Jobber or ServiceTitan prompts the link in the same way.